**How long session transcripts are kept**

A session's transcript stays in place until you delete it, because a session is a stateful resource. For the endpoints `/v1/sessions`, `/v1/agents` and `/v1/environments`, zero data retention (ZDR) eligibility is absent unless the setup is self-hosted Managed Agents under Legacy ZDR. HIPAA eligibility is absent as well, across every sub-feature, session budgets among them. These terms describe the Claude Managed Agents beta.